The `mcp_toolset` of the agent in the Sentry triage Managed Agents quickstart (`managed-agents/sentry` in anthropics/claude-quickstarts) is fail-closed, and it is used together with `mcp_servers`. Four Sentry MCP tools are enabled in it:

- `search_issues`
- `search_events`
- `get_sentry_resource`
- `analyze_issue_with_seer`